A field sales manager named Tobias wants to ask an AI assistant about his company's finance records instead of clicking through screens. He also wonders what the assistant would be able to reach: his own view of the data, or everything the company holds.

The Light connector in the Claude marketplace answers both points. Light is a finance platform for a company's spend, bills, cards and accounting, and the connector links it to Claude. According to the listing, it "lets Claude work with your Light data on your behalf, scoped to your account and your permissions." Claude therefore acts for Tobias, and its reach is bounded by his Light account and the permissions attached to it. To set it up, he uses the Add to Claude button on the Light listing.